**Q: Which beta flags does Claude's Skills feature need, and what is each one for?**

According to Anthropic's Claude Skills Cookbook in the anthropics/claude-cookbooks repository, Skills require three beta headers, which are values sent under the `anthropic-beta` header. Each has its own job:

- `code-execution-2025-08-25` enables code execution for Skills.
- `files-api-2025-04-14` is required for downloading generated files.
- `skills-2025-10-02` enables the Skills feature itself.

The cookbook lists all three under "Required Beta Headers," so the Skills value is only one part of the configuration it describes. Skills create files during code execution, and those files are then downloaded through the Files API, which is what the first two values cover.